**How to open a new matter in the commercial-legal plugin**

These steps describe the `new` subcommand of the `matter-workspace` skill in the commercial-legal plugin of Anthropic's claude-for-legal GitHub repository. A matter workspace is a folder that keeps one engagement's context separate from other engagements.

1. **Run the command with a slug.** A slug is the matter's identifier, written in lowercase with hyphens:

   ```
   /commercial-legal:matter-workspace new vendor-xyz-nda
   ```

2. **Pass the enabled check.** The skill has Claude begin by reading `~/.claude/plugins/config/claude-for-legal/commercial-legal/CLAUDE.md` and looking at `## Matter workspaces`. When `Enabled` is `✗`, the skill does not run. Claude is to explain, without raising an error, that this state is expected for an in-house practice with one client, and to point multi-client users to `/commercial-legal:cold-start-interview --redo` with a private-practice setting.

3. **Use an unclaimed slug.** Claude is told to confirm that the slug is absent from both `matters/<slug>/` and `matters/_archived/<slug>/`, and to ask for another if it is taken.

4. **Answer the intake interview.** It has seven items: the client (the party represented, or the internal business unit if in-house), the counterparty (there may be several), the matter type, the confidentiality level, the key facts in 2–5 sentences, overrides to the practice playbook that apply to this matter, and the slugs of related matters.

5. **Expect three files.** Claude is to write `matter.md` from a template, seed `history.md` with a single "Opened" entry and create an empty `notes.md`.

6. **Decide whether to switch.** The skill says not to switch to the new matter automatically. Claude is to ask whether you want to run `/commercial-legal:matter-workspace switch <slug>`.